**Briefing for a chief compliance officer: Claude for Financial Advisors**

This briefing summarizes what Anthropic says about oversight in Claude for Financial Advisors, a plugin for advisory practices.

**Advice.** Anthropic states that Claude does not give investment advice. It assembles information and drafts analysis, which the advisor reviews. The advisor keeps both the advice and the decision.

**Actions.** Placing trades and moving money are things Anthropic says Claude does not do. Notes, emails and CRM updates stay as held drafts until the advisor approves them.

**Client-facing language.** The compliance workflow gives drafts a second read against the SEC Marketing Rule. It flags what may need a closer look and what the chief compliance officer (CCO) should see, and it suggests rewording and disclosures. Two things come out of it: a working file for the CCO and a clean redraft. Anthropic's caution about its status reads: "It's a pre-check ahead of your review, not an approval."

**Data access.** Claude's reach is limited to the systems that the advisor has connected, at the level of access the advisor already has there. Each platform continues as the system of record for its own data. On Team and Enterprise plans, Anthropic does not train its models on customer data by default.

**Records.** Workflow activity can be documented to support the firm's recordkeeping and oversight. Anthropic describes the plugin as configured for an independent Registered Investment Advisor (RIA) practice, with the needed connectors, workflows and approval steps ready on day one.